Priya has fixed a bug in a helper of Anthropic's official C# SDK and wants to know what reviewers will expect beside the fix. She also added a small internal class along the way, and so far it is exercised only indirectly by a larger end-to-end test.

The CLAUDE.md contributor guide in the anthropic-sdk-csharp repository covers both points. A behaviour change comes with a test that fails before the change and passes after it. Priya should write that test, confirm that it fails against the old code, and confirm that it passes once her fix is applied. For the new internal class, the guide asks for unit tests of its own rather than only end-to-end coverage, so she adds a dedicated test class for it as well.